A community theater's box-office manager, Leopold, wants an AI agent to phone season subscribers about a rescheduled show. He would like to know which steps Claude has available for setting up the batch of calls, filling in the list and checking progress.

In the ThunderPhone connector, which gives Claude access to a workspace on the ThunderPhone voice AI platform, such a batch of outbound calls is a campaign. The campaign tools include `create_campaign`, `add_campaign_contacts`, `campaign_action` and `get_campaign_stats`. Leopold can ask Claude to create the campaign, add his subscribers as contacts, and later fetch the campaign's stats. Starting a campaign needs a second confirmation step before anything changes, while pausing or stopping one never waits. ThunderPhone's listing also states that outbound calling requires consent from the people called, which includes his subscribers.